**Worked example: reviewing a Binder Gauntlet report before it is shared**

Suppose a team has designed helical miniprotein binders with the `binder-gauntlet` skill from the anthropics/life-sciences GitHub repository and has repeated the back-tests for its own target. A reviewer reads the draft report against `binder-gauntlet/backtests.md` and finds four faults.

**The controls used fewer seeds than the panel.** This has to be rerun. Controls must pass through exactly the screen the session used: same programs, settings, construct, alignment, seeds and best-of-n rule. Results then go beside the panel's range, per program and combined, in the rubric's Part 3 table format.

**The developability table lists only the designs.** The skill's Part B, "developability profile", is meant to be run on the reference proteins as well, with both sets of ranges shown side by side. Each structure column should say whether it comes from a predicted or an experimental structure.

**A finalist has no Trp or Tyr.** That is one of three issues the back-tests page says recur in helical de novo panels. The other two are labile Asn/Asp motifs in the interface and alanine-heavy stretches that sequence scales read as hydrophobic. Found this late, the flaw means a redesign. At round one it would have cost nothing, which is why the guide checks all three inside the design loop.

**The summary quotes scores with no caveats.** The reviewer restores the four limits that must travel with the numbers: predictor confidence is not affinity, surviving reference proteins validate no threshold, the constructs differ from marketed formats, and the negatives are only presumed.